**Q: pip packages for the Claude + LlamaIndex ReAct agent notebook?**

Three of them. The Claude Cookbook's LlamaIndex ReAct agent tutorial (published March 2024, written in Python) begins with these notebook commands:

```python
%pip install llama-index
%pip install llama-index-llms-anthropic
%pip install llama-index-embeddings-huggingface
```

`llama-index` is the LlamaIndex framework itself. `llama-index-llms-anthropic` lets LlamaIndex use Claude as its LLM, through the `Anthropic` class in `llama_index.llms.anthropic`. `llama-index-embeddings-huggingface` supplies the embedding model, through `HuggingFaceEmbedding` in `llama_index.embeddings.huggingface`. The tutorial installs all three up front, before it builds either its calculator agent or its agent over document query engines.